Coverage under the Enterprise Frontier Safeguards (EFS, in beta) application splits three ways. Internal use is covered. A product for outside users that is not a promptable offering is covered too, and EFS is set up with one user profile for the whole application. A promptable offering, where outside people prompt the model and get open-ended responses, is not covered. Each of its customers applies for EFS or for Legacy zero data retention (Legacy ZDR), unless Anthropic lets the company check eligibility itself.